**Q: The RFQ said nothing about freight or payment. I figure Claude for Manufacturing drops in our usual terms and doesn't mention it, since that's standard practice?**

It uses your usual terms, but not silently. When a commercial term such as payment, freight, packaging or liability was never stated, the quote-build skill tells Claude to quote against the plant's standard and name that assumption on the explicit assumptions and exclusions list. If the customer did state a term and it clashed with the plant's, that gets flagged on the same list. The skill says this list is what protects the plant when the customer's expectations diverge later, and it calls it the part that everyone skips.